**Are Claude Code background sessions always kept from editing my main checkout?**

I've been assuming anything running in the background is walled off in its own worktree.

Not always. The `worktree.bgIsolation` setting chooses how background sessions isolate their file edits. Under the default, `"worktree"`, Claude Code blocks the `Edit` and `Write` tools under the session's current directory in the main checkout until the session calls the `EnterWorktree` tool.

The exception to remember: a session that you moved to the background with `←` or `/background` edits files in place, no matter what `worktree.bgIsolation` says. The other value, `"none"`, also lets background jobs edit the working copy directly.